Kwame, a backend developer, likes to split a large cleanup into parallel pieces: one helper for the tests, one for the documentation, one for the build scripts. His concern is that helpers started at the same moment could get confused about which job is theirs and try to kick off a sibling's task.

Claude Code addressed this for fork subagents in version 2.1.307. When several fork subagents are launched together, each is now told which launch is its own. According to the Claude Code changelog, the result is that "forks are much less likely to try to start each other's work."

The claim is about likelihood, and the changelog does not say the mix-up is impossible. To get the improvement, Kwame runs Claude Code 2.1.307 or later.